Hiro maintains a tool that writes API responses of many kinds into one activity log. After it removes a Claude project, he wants the log line to carry a recognizable marker saying that a removal took place, and so far he has been adding his own label by hand.

The response already contains such a marker. When the Delete project endpoint of Anthropic's Compliance API (`DELETE /v1/compliance/apps/projects/{project_id}`) responds, its body has a `type` field, a constant string that confirms deletion. Both its value and its default are `"claude_project_deleted"`:

```json
{
  "id": "id",
  "claude_project_id": "claude_project_id",
  "type": "claude_project_deleted"
}
```

Hiro can drop his hand-written label and log `type` directly. The field is declared optional, so his parser should accept a successful response in which `type` is absent.